Two assumptions can break a chat application that moves to Claude Opus 5.6. One is that a response opens with text; Python code should instead go through `response.content` and read `block.text` only where the type matches:

```python
answer = [block.text for block in response.content if block.type == "text"]
```

The other is that past turns can be edited freely, which risks a 400 error once the model's thinking is sent back with the conversation. Both problems trace to the `thinking` blocks that Claude Opus 5.6 can place at the start of a response.